`service_tier` is the grouping that reveals, in Claude usage data, which requests already go through batch processing and which still run at standard tier. The distinction matters when sizing the batch savings ceiling, which is 50% of standard-tier spend that no one is waiting on: traffic that already batches has no further discount to gain. A profile grouped by model alone hides this split and is not enough for the estimate.